**Breaking changes in Ruby SDK 0.1.0-alpha.1**

Version 0.1.0-alpha.1 (2025-04-08) of the Anthropic Ruby SDK raised the minimum supported Ruby version to 3.1, described then as the oldest non-EOL version. Its other breaking changes included a flatter error hierarchy, tagged enums in Sorbet type definitions, and JSON encoding of objects in multipart encoding. It also supported this style of iteration on `Stream`s:

```ruby
for item in stream
  # handle item
end
```